**One beta feature, eight spellings**

Managed Agents is the part of Claude Platform built around agents, sessions and environments. At the HTTP level it has a single vocabulary: the endpoints `/v1/agents`, `/v1/sessions` and `/v1/environments`, together with related resources. Anthropic's SDKs wrap these endpoints, and that support is in beta, which is why the word "beta" appears in the names a developer types.

Eight languages have an SDK: Python, TypeScript, Java, Go, Ruby, C#, PHP and Rust. Each one has its own GitHub repository, and the addresses follow one pattern, `https://github.com/anthropics/anthropic-sdk-<language>`. Go's repository ends in `-go` and Rust's in `-rust`. C# has to be spelled out, so its address is `https://github.com/anthropics/anthropic-sdk-csharp`.

The route from the client object to the agents resource takes four forms:

| Form | Languages |
| --- | --- |
| `client.beta.agents` | Python, TypeScript, Ruby |
| `client.beta().agents()` | Java, Rust |
| `client.Beta.Agents` | Go |
| `$client->beta->agents` | PHP |

Java and Rust add parentheses at each step. Go capitalizes both segments. PHP uses arrows and a `$client` variable.

Type names are more uniform than access paths. The prefix `BetaManagedAgents*` recurs across several SDKs, though what carries it varies: in Go it labels event types, in PHP it labels params, and in C# and Rust it labels types. Java also uses the prefix and supplies Managed Agents classes and builders.

A developer who can't recall a binding can therefore search the language's repository for `BetaManagedAgents`, `beta.agents` or `beta.sessions`, or for the equivalent namespace in that language, such as `Beta.Agents` in Go.